Joining or starting a Zoom meeting through the Meeting SDK in Unreal requires an identifier that says which meeting is meant. That identifier can be read from the Zoom invite, looked up in the web portal or retrieved through the Meetings API. In the Unreal Meeting SDK reference of the partner-built Zoom plugin (anthropics/knowledge-work-plugins on GitHub), the environment variable that carries it is `ZOOM_MEETING_NUMBER`.